**Automatic checks that travel between machines**

A web agency's tech lead wants a check to run automatically when certain events happen in Claude Code. Her developers keep their files in different places, so a path fixed to her laptop would break for them.

Event-driven automation in a plugin is done with hooks. Phase 5 of `/plugin-dev:create-plugin`, in the plugin-dev plugin, has Claude load the hook-development skill and follow these rules:

- Put the hook configuration in `hooks/hooks.json`.
- Prefer prompt-based hooks for complex logic.
- Use `${CLAUDE_PLUGIN_ROOT}` for portability.
- Create hook scripts if needed, and place them in `examples/`, not `scripts/`.
- Test with the validate-hook-schema.sh and test-hook.sh utilities.

The `${CLAUDE_PLUGIN_ROOT}` rule is the one that addresses her path problem, since the command names portability as its purpose.